# Worked example: building a `ResourceLink` for a source file

Suppose a tool on a Model Context Protocol (MCP) server finds the file `main.rs` and needs to report it. The server uses schema version 2026-07-28. Two content blocks could carry the result: `EmbeddedResource` (`type: "resource"`) would include the file's actual contents, while `ResourceLink` (`type: "resource_link"`) has no contents field and identifies the file by URI and metadata alone. Both are valid in a prompt or a tool call result. This tool only has to point at the file, so it returns a link.

The smallest valid link has three fields:

```json
{
  "type": "resource_link",
  "uri": "file:///project/src/main.rs",
  "name": "main.rs"
}
```

With no `title` present, a client should display `name`, even though `name` is intended for programmatic or logical use. The optional `title` exists for text that end users can read easily. The fallback differs for a `Tool`, where `annotations.title`, if present, is preferred over `name`.

Next the server adds a `description` and a `mimeType`:

```json
{
  "type": "resource_link",
  "uri": "file:///project/src/main.rs",
  "name": "main.rs",
  "description": "Primary application entry point",
  "mimeType": "text/x-rust"
}
```

The `description` says what the resource represents. Clients can use it to improve the LLM's understanding of the available resources, much like a hint to the model. "Primary application entry point" conveys the file's role, which the name `main.rs` does not spell out.

Besides `description`, `mimeType` and `title`, the link could carry `icons`, `annotations`, `size` and `_meta`. All of its fields except `type` come from `Resource`.